**`json.dumps(block.input, indent=2)`: a subagent's report**

`json.dumps(block.input, indent=2)` converts the arguments of a `report_findings` call into the string a subagent returns in Anthropic's Python orchestration mode example for the Claude API. The value is held in `report` while the response's other `tool_use` blocks are processed, and it is then returned with no further API request. When no report was filed, every `tool_result` block, each with `tool_use_id`, `content` and `is_error`, is sent back in a single user message.

```python
# set while looping over the tool_use blocks
report = json.dumps(block.input, indent=2)

# after the loop
if report is not None:
    return report
messages.append({"role": "user", "content": tool_results})
```